An academic support instructor is deciding whether to recommend a study tool, and she asks whether its memorization cards stand alone or connect to a student's outlining and bar practice. In the law-student plugin of Anthropic's claude-for-legal repository, the flashcards skill connects to two skills besides socratic-drill, the Socratic questioning skill.

The first is outline-builder. After an outline has been built or extended, Claude is to offer to generate flashcards from the new material. The second is bar-prep-questions. Bar prep subjects with poor flashcard stats weight higher in MBE drilling, so weak results on the cards shift multiple-choice bar practice toward those subjects. One link feeds new outline material into the deck, and the other carries deck results into bar prep.